`client.messages.create()` in the Python SDK can request a `get_weather` call from Claude Opus 5.6 without forcing it. The prompt names the tool, and `tool_choice` is `auto`:

```python
client.messages.create(
    model="claude-opus-5-6",
    max_tokens=1024,
    tools=[{**tool, "strict": True} for tool in tools],
    tool_choice={"type": "auto"},
    messages=[
        {
            "role": "user",
            "content": "What is the weather in Paris? Use the get_weather tool.",
        }
    ],
)
```

The list comprehension makes every tool strict. Real code should set `strict: true` only on custom tools whose `input_schema` fits the JSON Schema limitations, one of which is `additionalProperties: false` on every object. The model might still not call the tool.